**My MCP server pushes resource updates to lots of clients. Normal load tests only give me request latency. Can the Inspector measure how fast subscribers actually get notified?**

Yes. The MCP Inspector's load testing has a fan-out mode for exactly this. Request latency tells you nothing about the cost of sending `notifications/resources/updated` to many subscribers, or how long each subscriber waits for it. Add `--load-subscribe <uri>` to a load run, and the Inspector opens a number of sessions set by `--load-subscribers` (one if you leave it out), subscribes every session to that resource URI, and times the notifications rather than the requests.

```bash
mcp-inspector --cli https://example.com/mcp --method tools/call --load \
  --load-subscribe feed://live --load-subscribers 50 --load-duration 30
```

Running more than one subscriber requires an HTTP or SSE server.